A margin that is trending negative gets flagged for review with subtle yellow, whereas one trending positive is left unformatted or given a subtle green. If the margin falls below the peer average, highlighting it for discussion is something to consider rather than a requirement. The margin % rows themselves appear indented and italic with 1 decimal place. These conventions make up the Margin Row Formatting table in `references/formatting.md` of the 3-statement-model skill, in Anthropic's GitHub repository anthropics/financial-services.